**Reference card: the final state of a hill-climbed Claude app**

A hill-climb improves a Claude-powered app over rounds against a fixed eval. With a train/test split, train cases are the ones read while iterating, and test cases measure the result. A finished `/claude-api hillclimb` run leaves four things behind.

**1. The codebase.** It is set to the version that scored best on the test split, which may not be the most recent round. The headline result is the test-score delta from baseline to that winner. With a train/test split, both scores already exist from the per-round runs.

**2. `narrative.md`.** It is rewritten once more. The final status table stays first, and a four-part executive summary follows in this order:

```
(final status table)

Recommended change
Versus baseline
Why trust this
What else was tried
```

**3. `report.html`.** After the narrative is rewritten, this file is regenerated one last time with the full or lite builder. It is where a reader goes for case-by-case detail: transcripts in the full viewer, trace files in the lite version.

**4. A short text report.** It goes in the PR description when a pull request is wanted, and in a markdown file otherwise. It accompanies `report.html` and does not replace it, so transcripts and per-case results are referenced there instead of being copied in. It covers the headline with confidence intervals, a per-round table, and the changes currently applied, each tagged `[REQUIRED]` or `[TUNE]`.

One warning applies to the headline: if the test delta is within noise of zero, the report states that plainly and recommends against merging.